Unwanted Claude Managed Agents resources can appear after a sync when a repository holds other files shaped like definitions. Suppose a repo also contains a Claude Code plugin with `skills/*/SKILL.md` and `agents/*.md` files. Pointing the `ant` CLI's sync at `.` or at a folder makes it walk that tree and create resources from those plugin files along with the intended ones. The way to avoid this is to name only the definition files you wrote, one path each, as the arguments to `ant apply`.